**How to change workspace folders through a Claude Desktop bootstrap server**

`allowedWorkspaceFolders` lists the folders that Claude Desktop may use. When a bootstrap server (the organization's HTTPS endpoint for per-user configuration) changes that key, the effect on running apps depends on the kind of edit. The folder rules in steps 1 and 2 hold for Claude Desktop 20.12914.0 or later.

1. **Check whether the edit needs no restart.** That is the case for adding a folder without `isDefaultSelected` and without the `mode` `ro`, making a folder writable, and removing `allowedWorkspaceFolders` altogether. On these versions the same is true of changing `inferenceModels` and of setting `artifactsDesignEnabled` or `artifactsSlidesEnabled` to `false`.
2. **Check whether the edit starts early.** Removing a folder, making a folder read-only, or setting the key for the first time begins to apply before the restart and can interrupt running sessions. The app still asks for the restart, since running work can keep its folder access until then.
3. **Look at what else the response changes.** If it also changes a setting that needs a restart, the folder changes from step 1 and a changed model list wait for that restart. Inference credentials and local servers in `managedMcpServers` are restart-only settings. Before 20.12914.0, the model list is one too.
4. **Tell users what the prompt leads to.** In Claude Desktop 1.40609.0 and later, they can continue for `relaunchEnforcementHours`, 24 hours unless changed. Afterward the app blocks use until it restarts, and it relaunches by itself once two minutes pass without keyboard or pointer input and with no Claude task running.